**When the API emits `anthropic.sessions.<method>`**

The Claude API emits an `anthropic.sessions.<method>` OpenTelemetry span for every authenticated request to a Sessions API endpoint. This includes requests that the platform sends on a user's behalf. Two examples are a message sent in the Claude Console and a session that a scheduled deployment starts. Each of these platform-sent requests gets its span in a new trace.